**Finding flaws that no string match reveals**

Authorization bypass, insecure direct object references, injection, server-side request forgery, and weak cryptography are examples of problems that a scan for risky strings such as `pickle` or `document.write` cannot reliably expose. To have Claude Code look for these while Claude writes code, use the security-guidance plugin. The layer responsible is its end-of-turn review, which sends each turn's git diff to a security-focused Claude model after Claude replies. Work inside a git repository so that this layer runs, and expect that the reviewing model will sometimes overlook a problem.